A memory store attached to a Claude Managed Agents deployment is mounted in `read_write` mode by default. The only other available mode, `read_only`, mounts the store as a read-only filesystem. To check which of the two applies to a given attachment, look at the Anthropic Terraform provider's `anthropic_beta_deployments` data source, where the value is the string attribute `items.resources.memory_store.access`.